**Before porting a thinking-check test to another platform**

A test that works on the Claude API may be impossible on a cloud platform, even though the beta names would be identical wherever they are offered. Confirming support means reading the platform list on each beta's own page. If the preserved-thinking controls are absent, requests cannot be opted in for testing. An application using a model such as Claude Mythos 5.1 can still receive a 400 for edited history there. It recovers by removing the thinking, sending the request again, and recording and persisting that removal, a procedure called strip-and-retry.